Baremetrics is a plugin listed in the Claude marketplace. It gives Claude read-only access to Baremetrics SaaS analytics, where SaaS stands for software as a service. The data it covers falls into six areas: metrics, customers, subscriptions, plans, charges, and events. Because the access is read-only, Claude can look this data up through the plugin but cannot change it.